# Unit Tests Worth Writing for Go Code That Stores Claude API Requests

Two behaviors of the Anthropic Go SDK raise no error, which makes them good test targets.

The first concerns required fields. Nothing in the SDK checks that required body or query fields were set. A `MessageNewParams` without `MaxTokens` goes out with `0`, and the Claude API can accept that value and return no output.

The second concerns persistence. Types with `Param` in their names, including `MessageNewParams` and `ToolUnionParam`, exist for outgoing requests. `json.Marshal` handles them correctly, but decoding and encoding again can silently lose keys that the struct doesn't define, unknown variants of most unions, and explicit nulls on fields that aren't `param.Opt[T]`. The safe restore calls `UnmarshalJSON` so the fields are readable, then `param.SetJSON` (SDK v1.20.0 or later) to attach the raw bytes.

```go
func TestStoredRequest(t *testing.T) {
	original := anthropic.MessageNewParams{
		Model:     anthropic.ModelClaudeOpus5_6,
		MaxTokens: 1024,
		Messages: []anthropic.MessageParam{
			anthropic.NewUserMessage(anthropic.NewTextBlock("List the files")),
		},
		Tools: []anthropic.ToolUnionParam{{
			OfBashTool20250124: &anthropic.ToolBash20250124Param{
				Type: "bash_20250124",
				Name: "bash",
			},
		}},
	}
	b, err := json.Marshal(original)
	if err != nil {
		t.Fatal(err)
	}

	var params anthropic.MessageNewParams
	if err := params.UnmarshalJSON(b); err != nil {
		t.Fatal(err)
	}
	param.SetJSON(b, &params)

	if params.MaxTokens == 0 {
		t.Error("MaxTokens was never set")
	}
	if b2, _ := json.Marshal(params); string(b) != string(b2) {
		t.Error("restored request differs")
	}
}
```

The fixture adds the bash tool by filling the `OfBashTool20250124` variant of the tool union. The final comparison passes because `params` now marshals to the stored JSON, not to its fields. A test for a value that is itself a union must leave out the `UnmarshalJSON` call.